`stream.isStartShareScreenWithVideoElement()` tells Zoom Video SDK for Web code which element type to use for screen sharing. A true result means `stream.startShareScreen()` should receive an HTMLVideoElement; any other result means it should receive an HTMLCanvasElement. The Zoom plugin's singleton hierarchy guide makes this check before the share starts:

```javascript
// Check which element to use
if (stream.isStartShareScreenWithVideoElement()) {
  // Use HTMLVideoElement
  await stream.startShareScreen(videoElement);
} else {
  // Use HTMLCanvasElement
  await stream.startShareScreen(canvasElement);
}
```